Declaring the wait tool (`wait_20261101`) commits an application to answering it. With the entry in `tools`, Claude Opus 4.8 and newer models can call `wait` in any Claude Messages API response, whether or not an async tool call is running. The response has a `stop_reason` of `tool_use` and a block such as this, where `timeout_seconds` is optional:

```json
{ "type": "tool_use", "id": "toolu_02", "name": "wait", "input": { "timeout_seconds": 120 } }
```

Handle it in a tool loop that you write yourself, because the SDK's tool runner treats `wait` as an unknown tool.